Both-directions coverage is a task design requirement in Claude Platform's eval health checklist. It says that an evaluation suite (an eval) testing whether a behavior happens when it should must also test whether it stays absent when it shouldn't. An eval for "does the agent search when it should" needs cases for "does the agent not search when it shouldn't." Without them, an agent that always searches scores perfectly. Refusals, tool use and escalation fall under the same rule.